**Q: I've read plenty of screening memos that tuck the bad news away, and broker numbers don't always tie out. How does Anthropic's deal-screening skill tell Claude to handle that?**

The deal-screening skill in the anthropics/financial-services private-equity plugin covers both problems in its important notes. On risks, the instruction reads: "Be direct about red flags. Don't bury concerns". On the numbers, it reads: "If financials seem inconsistent or incomplete, flag it explicitly". So if a teaser left out EBITDA, or its stated margin didn't match its revenue and EBITDA figures, Claude is instructed to say so plainly instead of passing over it.